**Why redirecting a webhook URL stops your events**

Moving a receiver to a new address and leaving a `3xx` redirect at the old one ends deliveries, because Anthropic disables an endpoint that returns a redirect. Pointing the domain at a non-public IP address has the same result, as does a run of deliveries that keep failing. Events that occur in the meantime are skipped and never sent later. This behavior is automatic disabling, part of organization webhooks, which are in beta on the Claude API.